**Q: I installed `@modelcontextprotocol/client` and assumed everything comes from the package root, stdio transport included. Is that how the imports go?**

Not quite. In the TypeScript MCP SDK 2.0.0 or higher, a Model Context Protocol (MCP) client imports from two paths, and the stdio transport comes from a `/stdio` subpath:

```typescript
import { Client, ProtocolError } from "@modelcontextprotocol/client";
import type { CallToolResult } from "@modelcontextprotocol/client";
import { StdioClientTransport } from "@modelcontextprotocol/client/stdio";
```

`Client` and `ProtocolError` come from `"@modelcontextprotocol/client"`. `CallToolResult`, the type of an MCP tool result, comes from the same path through `import type`. `StdioClientTransport` is imported from `"@modelcontextprotocol/client/stdio"`. `Client` is the object your program uses to talk to the server, and `StdioClientTransport` takes the command that starts that server.